**Q: "Caylent runs on Claude" is a catchy line. Who said it, and what does it concretely cover?**

Randall Hunt, Chief Technology Officer at the AWS consultancy Caylent, said it in Anthropic's case study on the company. He listed four things behind it. Caylent deployed Claude Enterprise company-wide. It made Claude Code its engineers' primary development tooling. It instrumented Claude Tag in several workstreams across departments. And it built its global context management and autonomous backlog development systems entirely on Claude models.

Hunt added that Caylent puts the same patterns to work for customers through two channels: Caylent Accelerate, its agentic delivery system, and ACE, its Anthropic consulting division.